The owner of a janitorial company has three bids due this week: one for a new office client, one for a regular who orders the same floor waxing again and again, and one answering a city's formal request for proposals (RFP). He asks how long each should be.

The proposal-builder skill in Anthropic's Small Business plugin gives three different answers. Most small-business proposals should run two to four pages, which covers the new client.

A repeat customer for routine work can take one page. In the skill's words, "Do not make a customer who has bought this six times read a full proposal."

The RFP response goes as long as the RFP requires. The skill's reasoning is that compliance beats brevity there, and that page limits are usually mandated anyway.